Elation Health's Clinical Insights, which helps primary care clinicians search and summarize chart data, first launched in September 2025 on a model provider other than Anthropic. Three challenges limited its effectiveness. Speed was one: the median time to first results was 26 seconds, too slow for tightly scheduled visits. Trust was another, since clinicians needed summaries with clear citations back to source chart data. The third was fit for regulated healthcare workflows, where models must operate within HIPAA-compliant environments and strict governance frameworks.